Agent loops resend their growing conversation on every turn, which gives prompt caching on the Claude API a lot of repeated input to reprice. In Anthropic's published runs with high hit rates, cost fell several-fold. A workload-specific estimate that lands well beyond that level deserves a second look before it goes into a report. This published agent-loop range serves as a sanity bound, and its up-to-date numbers are on Anthropic's Cost Optimization page.